The saving rules of the contact-research skill (partner-built Common Room plugin, anthropics/knowledge-work-plugins) govern how Claude writes contacts to Common Room. Claude is told to ask before every write and to show the fields and values involved. Contact details must never be invented. Once the write is done, the skill has Claude report what was saved and anything that was rejected, together with the reason.